Anthropic's article "What are the key benefits of transitioning to agentic coding for software development?" argues that agentic coding, where AI agents such as Claude Code execute entire tasks autonomously, significantly lowers the barrier to contributing across the full stack. It offers three illustrations. Someone who is primarily a frontend developer can optimize database queries, a backend specialist can improve UI performance, and a junior developer can tackle infrastructure automation.